Dynamic workflows in Claude Managed Agents (beta) are written by the agent itself when it starts a workflow run, which divides a large job into phases carried out by threads. The workflow text stays out of the API's responses: no event stream carries it and no endpoint returns it. A client does receive related material, namely the run and phase names and descriptions in `workflow_run.created` and whatever the workflow handed each thread. Seeing the workflow itself means asking the agent to print it, which costs a paid turn.